**Questions a team lead asks about Claude artifacts**

Artifacts are docs, decks, designs and similar work that Claude builds beside a chat, each with a page that can be shared.

*Can several of us edit a deck at once?*
Yes. Anyone with edit access to a shared doc, deck, design, sheet or whiteboard can work at the same time as the others and see their changes live. Claude also takes change requests from the creator or from any teammate with edit access.

*Do we have to ask Claude to fix a typo?*
No. For a word or a number, click into the deck, doc or design and type, drag or resize. In a sheet, click a cell and type, and on a whiteboard, rearrange what's there. Claude Sheets and Claude Whiteboards are in beta on paid plans.

*What about the quiz Claude made us, or our dashboard's charts?*
A quiz is a custom artifact, built for work that fits no standard kind. Custom artifacts, and the charts and numbers in a dashboard (Claude Data, on paid plans), are changed by asking in the conversation or by leaving a comment with Send to Claude checked.

*How do we keep everything on brand?*
After the organization sets up its design system in Claude (colors, type and components), decks and designs follow the brand. Preferences about tone, layout habits and words to avoid can go in a skill, so they needn't be restated.

*We have a doc and now need slides. Do we start over?*
There is no need to explain the work again. Ask "Turn this Claude Doc into a six-slide deck," and Claude builds the new artifact from the existing one.